The system prompt for Claude Sonnet 5.6 on claude.ai and in the Claude apps can be read in Claude Platform's release notes. A system prompt is the set of instructions given to a model to guide a conversation. The published one is described as the prompt that the model uses on those two surfaces, the claude.ai site and the Claude apps. The page for this model sits at https://platform.claude.com/docs/en/release-notes/system-prompts/claude-sonnet-5-6, with the model ID `claude-sonnet-5-6` at the end of the address.